A sales enablement lead maintains her team's email templates, text-message templates, scheduling links and workflows in the CRM. She wants to check whether Claude's connection has tools named for those things, or only for deals.

Her team's CRM is Close. The Close MCP server, listed in the Claude marketplace, connects it to Claude via the Model Context Protocol (MCP). Its tool list has eight tools whose names start with "find":

- `find_email_templates`
- `find_sms_templates`
- `find_scheduling_links`
- `find_workflows`
- `find_lead_smart_views`
- `find_lead_statuses`
- `find_opportunities`
- `find_pipelines_and_opportunity_statuses`

The first four match the materials she looks after: email templates, SMS templates, scheduling links and workflows. The other four are named for lead smart views, lead statuses, opportunities, and pipelines with opportunity statuses.